The advisor strategy is one of the topics in "Getting more out of Claude Platform," a Code with Claude session. Anthropic's description presents it as a cost-effective way to raise intelligence, telling attendees that they will "use the advisor strategy for a cost-effective intelligence boost." It is the last item in a list of live demo subjects that also includes prompt caching, tool search, programmatic tool calling and compaction.